A fraud analyst at a health insurer has just finished a sweep of a quarter's claims. The referral packets look solid, but she suspects some billing patterns slipped past every rule she ran, and she wants a structured way to look for them.

The fraud-detection skill in the healthcare plugin of Anthropic's anthropics/healthcare GitHub repository has a step for this. The skill ships with 22 deterministic detectors, numbered D1 through D22, which catch things like NCCI edits, exclusions and impossible days. Its PROPOSE-DETECTORS.md document, titled "Propose new detectors — close the loop," describes a follow-up step that runs after a sweep. The step mines the claims for patterns those 22 detectors don't cover. The analyst runs it once her sweep has finished, and it returns proposals for new detection logic that she can review.